**Default effort level in Claude Enterprise**

A default effort level can be set in Claude Enterprise alongside a default model, either for the organization or for a role. Effort means how much work the model puts into a response, and a higher level costs more tokens. There is also a setting, in beta, that starts every new conversation on those defaults, meaning the default model together with the default effort level.